**Pairing session: one streaming function, several Claude models**

Ines had a working TypeScript script against the Claude API and wanted to reuse it across models. Her starting point called `client.messages.stream` with `model: "claude-opus-5-6"`, `max_tokens: 64000` and a single user message, "Write a story", then looped over the events.

"Does the loop change per model?" she asked.

Tomas pointed at the condition and suggested leaving it alone. It waits for a `content_block_delta` event whose `delta.type` is `text_delta` and writes `event.delta.text`. The part to vary, he said, was the `thinking` object, which configures the model's reasoning.

"There are two forms," he went on. "Fable, Mythos 5/5.1/5.2, Opus 4.6+ and Sonnet 4.6+ should get `thinking: {type: "adaptive"}`. Anything older than that group gets `thinking: {type: "enabled", budget_tokens: N}` instead, where N is the token budget."

They made the budget an optional argument that callers pass only for an older model:

```typescript
async function printStory(model: string, olderModelBudget?: number) {
  const stream = client.messages.stream({
    model,
    max_tokens: 64000,
    thinking:
      olderModelBudget === undefined
        ? { type: "adaptive" }
        : { type: "enabled", budget_tokens: olderModelBudget },
    messages: [{ role: "user", content: "Write a story" }],
  });

  for await (const event of stream) {
    if (
      event.type === "content_block_delta" &&
      event.delta.type === "text_delta"
    ) {
      process.stdout.write(event.delta.text);
    }
  }
}
```

Ines called `printStory("claude-opus-5-6")` with no second argument. Tomas added a comment at the call site warning against passing a budget there, because Claude Opus 5.6, like Claude Sonnet 5.6 and Claude Opus 5.5, returns a 400 for `budget_tokens`.